**How to set `CLAUDE_CODE_MAX_CONTEXT_TOKENS` for Claude Desktop behind an LLM gateway**

Use this procedure when Claude Desktop sessions reach models through an LLM gateway under IDs the session doesn't recognize, and those models accept a window other than 1M tokens. Without it, the session assumes 200K tokens for those IDs and compacts (summarizes the conversation and continues) near that point.

1. List every unrecognized model ID that the device uses, such as routing aliases whose `inferenceModels` entry has no `behavesAs`, and find the context window of the model behind each one.
2. Pick the smallest of those windows. The variable holds one number, and the device applies that number to every unrecognized ID for which a session would assume 200K tokens. A larger value would let sessions send requests that the smallest model can't accept.
3. Express that window as a count of tokens. For a 500,000-token window, the value is `500000`.
4. Add the variable to the `env` block of Claude Code managed settings with this name and value:

```
CLAUDE_CODE_MAX_CONTEXT_TOKENS = 500000
```

5. Repeat the change on each device. The setting is per device.

Take care at step 4. Introducing new managed settings can replace Claude Desktop's policy, and the sandbox is part of what can be replaced. Add the variable by following the "Add a key to Claude Code managed settings" procedure.